**Q: Someone told me the Claude Security workflow can use a Bedrock API key and drop the AWS sign-in step. True?**

It's true, for a Bedrock API key that has an expiry. In a workflow for the Claude Security plugin's GitHub Action, such a key can take the place of the `aws-actions/configure-aws-credentials@v4` step that assumes an IAM role. Store the key as a secret and set `AWS_BEARER_TOKEN_BEDROCK` in `env:` from that secret. You also set the `aws_region` input on the action, which is spelled with an underscore, unlike the `aws-region` input of the sign-in step it replaces.